# Worked Example: Rewriting a Dashboard Prompt for a Current Claude Model

A developer has a prompt that was tuned for an earlier Claude generation and now sends it through the Claude API to a Claude 4.6 model. The old version reads:

```text
System: Be extremely thorough. Use your tools aggressively at every opportunity.
User: Create an analytics dashboard
```

**Pass 1: soften the pushing.** The system line is anti-laziness prompting, meaning instructions that urge a model toward more thoroughness or heavier tool use. Previous models needed such instructions. Claude 4.6 models are more proactive and might overtrigger on them, reacting more strongly than intended, so the developer scales this guidance back.

**Pass 2: add modifiers.** A modifier is wording that asks for higher quality and more detail, and it can improve what current Claude models produce. The user line becomes:

```text
Create an analytics dashboard. Include as many relevant features and interactions as possible. Go beyond the basics to create a fully-featured implementation.
```

**Pass 3: describe the result.** A migrated prompt should state exactly what the output ought to contain. The developer wants a revenue chart above a table of recent orders, so that layout goes into the prompt.

**Pass 4: name the extras.** Animations and interactive elements should be asked for outright when they are wanted. One more sentence covers them:

```text
Put a revenue chart at the top and a table of recent orders below it. Animate the chart when the data changes, and make the table columns sortable.
```

The finished prompt has less general pressure about effort and tools, and more detail about the dashboard itself.